A developer of a math-homework helper on Claude Haiku 5.5 pastes a fresh test key into the terminal, runs a diagnostic and finds that the key was never used. An older credential was still exported in the same session.

The diagnostic is `drop_block_probe.py`, the Python tool that tests preserved thinking, the binding between a `thinking` block and its earlier conversation. It is first-party only and calls `/v1/messages`. Two environment variables can authenticate it:

- `ANTHROPIC_API_KEY` is sent as `x-api-key`.
- `ANTHROPIC_AUTH_TOKEN` is sent as a bearer token.

When both variables are set, only the token is sent. That explains the ignored key, and leaving only `ANTHROPIC_API_KEY` set makes the probe use it. Because the probe is first-party only, it cannot replay captures taken on Amazon Bedrock or Google Cloud Vertex AI.